**Resumable Messages: one turn, several requests**

The Claude API's Resumable Messages feature, currently in beta, separates an assistant turn from a single request. A long response can pause partway through, and the API can then return a resumption token. When a later request includes that token, Claude carries on from the point where the output stopped. The work done before the pause is kept, so the turn is finished in the later request and is not restarted from the beginning.